An application built on the Claude Messages API can detect that Claude declined a request by looking at `stop_reason`, the field that explains why generation ended. A declined request carries the value `"refusal"`. From there, the code should inspect `stop_details` in the same response and then try again on another model chosen as a fallback. That guidance covers requests without the beta Resumable Messages feature, which defines its own steps.